**If I send a `model` object without `effort` when updating a Claude Managed Agents agent, what happens to the effort level I set earlier?**

The outcome depends on whether the model `id` changes. A `model` object supplied on `POST /v1/agents/{id}` replaces the stored one, and `effort` is the single field inside it that is handled differently.

- **Same `id`:** leaving out `effort` keeps the level already stored.
- **Different `id`:** leaving out `effort` resets it to the new model's default.

Suppose the agent has `{"id": "claude-opus-5-6", "effort": "high"}`. An update that sends the following keeps `high`:

```json
{"model": {"id": "claude-opus-5-6"}}
```

Had the update named another model `id` with no `effort`, the agent would take that model's default level. Include `effort` explicitly when switching models if you want a particular level.